**Code review: recovery script for a paused deployment**

The script below uses the Python SDK for Claude Managed Agents (beta). Its target is a scheduled deployment, which fires agent sessions on a cron schedule. A subagent of the deployment's agent was archived, so the next trigger wrote a failed run with `agent_archived_error` and paused the deployment. The author has since updated the agent to replace that subagent and proposes:

```python
def recover(client, deployment_id):
    client.beta.deployments.unpause(deployment_id)

def hold_during_maintenance(client, deployment_id):
    client.beta.deployments.archive(deployment_id)
```

**Comment on `recover`.** A step is missing. Editing the agent does not change the version that the deployment uses, so it still points at the version that references the archived subagent. Before unpausing, update the deployment and send the same agent ID in the `agent` field, which moves it to the agent's latest version. The full sequence is agent update, deployment update, unpause.

It is also worth testing before the schedule resumes. A manual run works while the deployment is paused and creates a session immediately:

```python
client.beta.deployments.run(deployment_id)
```

The caller should know that `unpause` clears `paused_reason` and resumes from the next scheduled occurrence, without replaying the triggers that fell inside the pause.

**Comment on `hold_during_maintenance`.** Blocking. Archive is terminal: the schedule stops and the deployment can never be modified again. A maintenance hold must be reversible, which calls for pause:

```python
def hold_during_maintenance(client, deployment_id):
    client.beta.deployments.pause(deployment_id)
```

Pause suppresses upcoming scheduled triggers but lets sessions that are already running continue.